**`StartActivity` and `Inject`: the two trace-linking calls for Claude API code in C#**

`StartActivity` and `Inject` each connect Claude API spans to an application's own OpenTelemetry traces, and they serve different clients. `StartActivity`, on an `ActivitySource`, opens your span, and an Anthropic C# SDK call made inside it is nested under that span. `Inject`, on `TraceContextPropagator`, covers raw HTTP or another client by writing the active span's trace context into the request headers.

```csharp
// With the SDK (also add "MyService" to the tracer provider with AddSource)
var source = new ActivitySource("MyService");
using (source.StartActivity("summarize_issues"))
{
    var message = await client.Messages.Create(parameters);
}

// Without the SDK
new TraceContextPropagator().Inject(new PropagationContext(Activity.Current?.Context ?? default, Baggage.Current), request, (carrier, key, value) => carrier.Headers.Add(key, value));
```